Ahmed, an infrastructure engineer, has the material for last night's outage scattered around: a template in one directory, a runbook in another, a log dump in Downloads, and a graph screenshot on his desktop. He wants Claude to see all of it and to leave its output somewhere the team will find it.

A working folder in Claude Cowork solves both problems. He drags the postmortem template, the runbook, and any log exports or graph screenshots into one folder and points Claude at it. An example layout:

```
Incidents / 2026-04-22-checkout-5xx
  postmortem-template.md
  checkout-service-logs.txt
  error-rate-graph.png
```

Claude reads the template from that folder. It then writes three things back to the same place: the postmortem draft, the timeline, and the action-item tracker. The folder's name appears in Cowork's chat bar.